Before rolling a new tool out to his reps, a team lead wonders whether a junior seller could use it to read meetings that only managers can open today. The Claap plugin for Claude does not widen anyone's access. It works with the Claap workspace the team already has, and every call it makes is scoped to one workspace and to the user's own permissions. As a result, Claude sees exactly what that user sees in Claap. Private spaces stay private. If the junior seller cannot open a manager's private space in Claap, asking Claude through the plugin will not reveal it either, because Claude operates under the seller's own permissions.